**Design note: one stored agent, many session variants in Claude Managed Agents**

*Problem.* A report-writing service runs every job from one agent, the persisted, versioned object that holds a model, system prompt, tools, MCP servers and skills. Some jobs need a different model or tool list, and the team does not want a new agent version for each variant.

*Options.* The platform has two session-local ways to depart from the stored configuration. The first is the `agent_with_overrides` form of the `agent` parameter, passed when the session is created. The second is `sessions.update()` on an existing `idle` session, which reaches `agent.tools` and `agent.mcp_servers`. Neither edits the agent object, and neither produces a new version.

*Decision.* Jobs that differ in `model`, `system` or `skills` are configured at creation, because that is the only opportunity. The model configuration, with its `inference_geo` pin, and the configured `system` field are fixed for as long as the session exists. In Python:

```python
session = client.beta.sessions.create(
    agent={
        "type": "agent_with_overrides",
        "id": agent.id,
        "model": "claude-opus-5-6",
    },
    environment_id=environment_id,
)
```

This `model` value replaces the agent's `model` object in full, so the agent's `effort` and `inference_geo` pin are not carried over.

*Traceability.* The response's `agent` object shows the configuration after overrides, while its `id` and `version` still name the base agent. The service logs those two values to link each job to the agent it came from.

*Limit for multiagent jobs.* Overrides apply to the coordinator and to its `{type: "self"}` copies. A roster agent referenced by ID always runs with the configuration it was created with, so the override above would not change that agent's model.